**Pods allowed to remain after an MCP tunnel shutdown**

Two exceptions aside, no tunnel pod should survive the Helm shutdown of a compromised Claude Enterprise MCP tunnel stack. On Argo CD installs, finished pods from the `mcp-tunnel-cert-renew` CronJob may remain. Pods from a failed setup Job, the `mcp-tunnel-setup` pods, may also remain up to the point when the stored credentials are deleted. Any other tunnel pod means repeating the stop commands. For an install named `mcp-tunnel`, the listing to inspect comes from:

```bash
kubectl -n mcp-tunnel get pods
```